Intuit TurboTax, a plugin for Claude, offers what its marketplace listing calls a simple tax estimator. As the listing describes it, the estimator guides users through the information they need. It also shows the result along the way: users see their refund, or the amount they owe, as they go. The listing presents this estimator as the place to start with the plugin.